**Got `budget.max_list_cost must be greater than the session's consumed list cost` from Claude Managed Agents. So caps can only go up?**

Caps can move in either direction. The 400 concerns what the session has already spent, not the previous cap. A new `max_list_cost` may be higher or lower than the old one, provided it is strictly greater than the consumed list cost, which is the session's usage so far priced at public list rates.

Suppose the cap is `"6000"` ($60.00, since amounts are in cents) and the session has consumed $18.00. Lowering the cap to `"3000"` is valid. Setting `"1500"` fails, and so does `"1800"`, because a value equal to the consumed cost is not strictly greater.